In a video editing assistant, Claude calls a tool that the team wrote to render a preview clip. Rendering is slow, and the developer has bolted on a fake "check back later" reply with a polling tool.

Async tools are the Claude Platform feature to look at for the render step. They are generally available (GA), not beta, on the Claude API, Claude Platform on AWS, Amazon Bedrock, Google Cloud Vertex AI and Microsoft Foundry, so the team's choice among these five platforms does not rule them out.

The restriction concerns the kind of tool: only custom tools, the ones a developer defines, can be async. The render tool qualifies. A server-side tool such as web search does not. Async tools also have their own list of supported models, which the developer should check for the model in use before removing the workaround.